Which hostnames does a Claude Enterprise MCP tunnel involve, on what ports, and how does it work with a forward proxy? Those questions fall under the tunnel's network requirements. An administrator who instead wants to look up a chart value or a proxy setting, perhaps while editing a running tunnel to add a route to an OAuth authorization server, is dealing with the tunnel's configuration.